**Q: New to writing Claude Code mods. One of my hooks does something slow. If the user interrupts, how does my code find out it should give up?**

Use `next.signal`. A hook in a Claude Code mod has the shape `async ($, e, next) => { ... }`, where `$` is the mods API, `e` is the event, and `next` passes the event on. The `next` function carries a `signal` property, which is an `AbortSignal`.

That signal aborts when the event your hook is handling gets abandoned, and a user interruption is one example of that. Pass `next.signal` to anything long-running inside the hook:

```javascript
// slowWork is a function of your own that accepts an AbortSignal
await slowWork(next.signal)
```

This mechanism is for work done inside a hook. Background timers end differently: they stop after the module reloads.